Priya is writing a C++ meeting bot for a sales-training company, and frames of participant video have started arriving. She needs to know how big each picture is, where the pixel bytes live, and whether the image is turned.

In the Zoom Meeting SDK for Windows, the `YUVRawDataI420` object answers all three questions. The Windows reference in the Zoom plugin, part of Anthropic's knowledge-work-plugins repository, lists seven methods for it. `GetStreamWidth()` and `GetStreamHeight()` return the video width and height as `uint32_t`. The picture is stored as three separate planes, so there are three buffer getters: `GetYBuffer()`, `GetUBuffer()` and `GetVBuffer()`, each returning a `char*`. `GetBufferLen()` gives the total buffer length as `uint32_t`, and `GetRotation()` returns the rotation angle as an `int`.

Priya reads the dimensions first, then copies the Y, U and V planes, and checks the rotation angle before saving the frame.